To stop a long screenplay from going stale during a writer's coffee break, a script-feedback tool on Claude Mythos 5.2 sends "still there?" messages and throws the replies away. Those replies cost output tokens.

Claude prompt caching has a cleaner keep-alive on Claude Fable 5.2, Claude Fable 5.1 and their Mythos counterparts. While the session is idle, re-send the previous request with `max_tokens: 0` shortly before the 5-minute cache entry would expire. In the Python SDK, with the last request's arguments saved in `previous_request`:

```python
keep_alive = {**previous_request, "max_tokens": 0}
keep_alive.pop("stream", None)
client.messages.create(**keep_alive)
```

The request refreshes the entry's timer and bills only a cheap cache read, with no output tokens. Expiry is counted from the start of the last request.

On these models `max_tokens: 0` is rejected with `stream: true`, with structured outputs (`output_config.format`) and in Message Batches. The last two cases call for the 1-hour TTL.